When the agent in a tabletop game master app declines a player's idea, the app shows a banner. Testers see it three times for one incident and never for another.

In Claude Managed Agents (beta) with async tools, only an idle event reports a refusal. Nothing reports it while one of the agent's scripts works, and no event does if the agent reads a message first.

The report is in `stop_details` (`stopDetails` in Java and PHP, `StopDetails` in C# and Go). With no script open, the idle event can have `end_turn`, which includes the refusal only if it gave a category or an explanation. A `requires_action` idle event, sent when a call awaits an answer, includes it even without either. Later idle events can repeat it until the next model request, so the app shouldn't treat each one as a new refusal.